**Q: I'm new to the claude-for-legal corporate-legal plugin. If I ask the closing-checklist skill what's left to close, what do I actually get back?**

You get the Mode 4 report, called "What's blocking," which the skill produces when you haven't supplied a status update. It is titled "Closing Checklist Status" with the deal code and date. The top shows the target close date with the number of days out, followed by item counts: total, done, in progress and not started. Items are then sorted into four sections:

- 🔴 Blocking and at risk
- 🟡 Blocking, on track
- ✅ Complete, given as a count with a collapsed list
- Not blocking (post-closing, informational), given as a count